**Q: Our laptops have a system proxy, but I want Claude Desktop on 3P to use a different one. Can I point it somewhere else, and what happens when that proxy is offline?**

Set the managed-configuration key `egressProxyUrl`, labeled Proxy server URL in the app. It takes a string and has been available since version 1.44121.1. The app's traffic and the agent's traffic then go through that HTTP proxy rather than following the operating system's proxy settings.

If the proxy is unreachable, requests fail; the app does not fall back to a direct connection. The key still only chooses a route and is not a network access control. It is MDM only, so set it in an MDM profile or the local configuration file.